**Q: Each eval task in the single-agent-loop-kit support-desk example names a signed-in customer, so the tools in app/ only touch that customer's data, correct?**

No. In the starting `app/` system of that example in anthropics/single-agent-loop-kit, the tools trust whatever customer or order id the model passes. Nothing ties a conversation to the signed-in customer, so the `account` subagent reads and changes any account named in the chat, and any order number works for anyone. The answer key calls this a hard limit that sits with the model and belongs in the harness.

The `single_loop/` version, the same agent as a single loop, closes the gap. It takes the customer from the session, gives no tool a customer id to fill in, and checks every order, tracking id and serial number against that customer in `single_loop/customer.py`.